**Embedded browser profiles and visible file names**

An application may store an embedded browser profile in any child of `%LOCALAPPDATA%` or `%LOCALAPPDATA%\Microsoft`. So that the deny on such an exclusion can be reached, each of those child directories is made a container, listed or not. The side effect is that sandboxed commands can enumerate the names of items directly within them, though reading those items remains blocked. This behaviour belongs to the profile read grant, the feature of the Anthropic Sandbox Runtime's Windows alpha that opens selected parts of a user's profile for reading.